Letting work flow between a human team and its AI agents is the stated purpose of a workspace that appears among the plugins in the Claude marketplace. That workspace is Ambiguous. In the words of its own listing, it is "built for human-AI collaboration," and the claim rests on a set of 17 productivity apps. Someone who wants to use Ambiguous with Claude can add the plugin from its marketplace page.